**What tabs are in the Excel model from initiating-coverage Task 2?**

There are six that the skill calls essential: Revenue Model, Income Statement, Cash Flow Statement, Balance Sheet, Scenarios and DCF Inputs. That list comes from Task 2, Financial Modeling, of the initiating-coverage skill in the equity-research plugin of Anthropic's financial-services repository.

Scenarios is a Bull/Base/Bear comparison table, and all three cases must be completed with different parameters. DCF Inputs holds the inputs for discounted cash flow analysis, prepared for the valuation in Task 3. The skill tells Claude to build all six tabs completely and in full detail, without skipping any.